One folder list in Claude Desktop on 3P (third-party) can point to a different location for each user, because certain path prefixes are expanded per user. The supported ones are `~`, `%OneDrive%`, `%OneDriveCommercial%`, `%OneDriveConsumer%`, `%APPDATA%`, `%LOCALAPPDATA%`, `%USERNAME%` and `%XDG_DOCUMENTS_DIR%`. If an entry relies on a variable outside that set, or on a listed variable that is unset for the user, that entry contributes no folder. This expansion applies to the `path` attribute of entries in the managed-configuration key `allowedWorkspaceFolders`.

```json
{"path": "%XDG_DOCUMENTS_DIR%"}
```